The owner of a small kite-surfing school pays for a lesson planner that runs on Claude Opus 5.6 through the Messages API. He would like instructors to read why Claude picked a certain beach and hour, but he assumes that showing the reasoning adds to the bill and that hiding it is the thrifty choice.

Visibility has no effect on price. Thinking, the reasoning Claude does ahead of its answer, is charged in full as output tokens whether anyone sees it or not. A response with blank thinking blocks is billed for that work too. Asking for a readable summary costs the same as leaving it out, so his developer can switch it on in Python:

```python
thinking={"type": "adaptive", "display": "summarized"}
```

If routine plans cost too much, the setting to lower is effort, which controls how readily and how deeply Claude thinks.